**Comparing the figures from Medgate's Claude Code pilot**

Anthropic's case study of Medgate, a European telemedicine provider, reports the following results from a three-month pilot of Claude Code. The table sets each figure beside the condition or mechanism attached to it.

| Area | Reported change | Condition or mechanism |
|---|---|---|
| Delivery time | 50-99% reduction | For some development features |
| Bug resolution | 90% faster | Automated root cause analysis |
| Code quality | 50% improvement | AI-enhanced pull request (PR) reviews |
| Writing test cases | 80% faster | The headline list says "up to 80%" |
| API testing | Improved by 50% | None stated |
| UI testing | Improved by 30% | None stated |
| Refactoring tests | Improved by 70% | None stated |

Among the testing figures, writing test cases shows the largest gain and UI testing the smallest. The case study says that these gains ensured test coverage met medical device standards while significantly reducing manual effort.

Two further results are expressed in units of time instead of percentages. After the consulting partner OWT integrated Claude Code into Medgate's core implementation processes, turning detailed healthcare specifications into working features went from weeks to days. Refactoring cycles that once took days now complete in hours.

The pilot's results came from more than one kind of system: backend systems, analytics platforms processing patient interactions, and complex integrations with external healthcare systems.